**Findings in your language, with a place for each CLAUDE.md suggestion**

Advice written in the language chosen in `/config`, and a stated location for every proposed CLAUDE.md addition, both arrived in Claude Code 2.1.359 on January 5, 2027. The command that supplies them also became optional in that release, because it was made a built-in plugin that a user can disable from `/plugin`. The command is `/insights`.